Volunteers at a genealogy society use Claude to write short summaries of transcribed family letters, submitting them in bulk. The coordinator has been tracking job IDs by hand in a spreadsheet, and several rows are missing. He would like the platform to tell him which jobs exist and how far along each one is.

The Message Batches API, Claude's asynchronous route for bulk Messages API requests, can list batches. With the Anthropic Python SDK:

```python
import anthropic

client = anthropic.Anthropic()

for batch in client.messages.batches.list(limit=20):
    print(batch.id, batch.processing_status)
```

Each line printed pairs a batch's ID with its `processing_status`; a finished batch shows `"ended"`. Passing `limit=20` does not end the loop after twenty entries. Iterating the result auto-paginates, so the loop continues past the first page until all batches have been printed.